**The `zoomCampaignSdk:ready` event and `show()`**

`zoomCampaignSdk:ready` is the window event that a page waits for in the Campaign-First Pattern of the Zoom plugin's Virtual Agent web example (partner-built, in anthropics/knowledge-work-plugins). The page registers a listener for it with `window.addEventListener`, and the handler's first statement is a call to `window.zoomCampaignSdk.show()`.

```javascript
window.addEventListener('zoomCampaignSdk:ready', () => {
  window.zoomCampaignSdk.show();
  window.zoomCampaignSdk.on('engagement_started', () => {
    console.log('engagement started');
  });
});
```